Prompt caching and message threads do different jobs on the Claude API, and a thread cannot stand in for the cache. A message thread lets calls after a conversation's first upload only their new messages, but it caches nothing, and the model still reads the full conversation each time. To judge what a thread adds, compare a version with the thread against a version without it, leaving prompt caching enabled in both.